A tutoring app running Claude Sonnet 4.6 on Foundry wants to shrink long lessons into a summary whenever it chooses. That ability is the on-demand compaction beta of the Messages API, and for Sonnet 4.6 it is listed on Microsoft Foundry (hosted on Anthropic) but not on Microsoft Foundry (hosted on Azure). If the app must stay on the Azure-hosted offering and keep a Sonnet model, its listed choices are Claude Sonnet 5, Claude Sonnet 5.5 and Claude Sonnet 5.6.